**Review comments on a cost spreadsheet for Claude Opus 5.6**

A colleague's spreadsheet budgets a sublease review on the Claude API with a single line: "1,000 agreements, Claude Opus 5.6, $556." Four comments follow.

**1. Label where the number comes from.** The $556 USD figure is Anthropic's estimate for Claude Opus 5.5 on 1,000 agreements of 300,000 characters each. It breaks down as 108,000 input tokens per agreement at $4.00 per million, or $432, plus 6,200 output tokens per summary at $20.00 per million, or $124. The output count includes thinking tokens.

**2. The rates transfer, and the counts might not.** Opus 5.6 is priced the same as Opus 5.5, at $4.00 USD per million input tokens and $20.00 USD per million output tokens. Borrowing the Opus 5.5 estimate as a guide is therefore reasonable. Add a note that token counts can differ between the two models.

**3. State the input assumption.** The 108,000 figure is extrapolated. Anthropic's example request on a sample agreement used about 105,000 input tokens on both Claude Opus 5.5 and Claude Haiku 5.5, about one token per 2.8 characters, and that rate was then applied to 300,000 characters. If our agreements are not 300,000 characters long, the $432 line does not describe them.

**4. Replace the borrowed total with a measured one.** Output length shifts between documents and between runs, so our cost might differ from the published one. Summarize a few of our own agreements, multiply the token counts of each response by the model's rates on the Pricing page, average the results, and scale the average to the number of documents we hold.